The AI Integration guide in the Zoom plugin for Claude, part of Anthropic's knowledge-work-plugins repository, states three prerequisites for building real-time AI features on Zoom meetings. The first is either access to RTMS, which provides real-time meeting media, or the Meeting SDK for Linux. The second is an AI/ML service, for which the guide names OpenAI, Azure or a custom service. The third is real-time processing infrastructure.